"Why did my value disappear overnight?" asks a developer at a property-management firm. She wrote a channel setting through code on Monday, with manual edits locked, and on Tuesday it held something else.

The lock she turned on is Claude Tag read-only mode, part of the Claude Tag API (in beta, for Claude Enterprise organizations only). It refuses some manual changes in claude.ai and Slack and allows others. When an allowed change comes after an API write, it replaces that write, because the later change wins. The reply mode (`reply_mode`) is one setting that people can still change this way.

With the mode off, the exposure is wider: people can replace any setting or any Bundle attachment. Her sync tool should therefore treat API-written values as replaceable in both states, with fewer of them replaceable while the mode is on.